**`bucket_width` in the Admin Cost API**

The Cost API (`cost_report`) in Anthropic's Admin API returns data in time buckets, which are fixed intervals of aggregated figures, and `bucket_width` sets their length. This endpoint accepts a single value, `1d`, meaning one day. A request can return at most 31 buckets, which equals 31 days. The Claude Cookbook's Python example respects both limits in its request parameters, where `days_back` is the number of days wanted:

```python
"bucket_width": "1d",  # Only 1d supported for cost API
"limit": min(days_back, 31),  # Max 31 days per request
```